**Q: To get a release note drafted during a long deploy, I planned on spinning up a second session in parallel. Is that the pattern?**

One session is enough. Claude Managed Agents has async tools (beta, header `managed-agents-2026-04-01`), which let a single session deal with a slow custom tool and another request together. A custom tool is one that your client executes for the agent.

The flow looks like this: you send "Deploy main to staging.", the agent calls `deploy`, and your client starts that work in the background. While it runs, you send "While that runs, draft the release note." to the same session. You can receive the draft without waiting for the deploy to end, and your client sends the deploy's result whenever it's ready. Async tools are turned on when you create the session.